**How can I get a machine-readable list of my Claude Code sessions without opening the interactive screen?**

Run `claude agents --json`. It prints a JSON array of sessions and exits, so a script can consume the output without opening agent view, the research-preview screen that plain `claude agents` shows.

```bash
claude agents --json
```

Two groups of sessions appear by default: any session whose process is running, and background sessions in the `working` or `blocked` state even when they have no running process. Keep one limitation in mind: when several machines or containers share one `~/.claude` directory, a running session may not show up in the output.